`break loop` is a labeled break, used in TypeScript event handlers for Claude Managed Agents (beta). The `loop:` label goes on the `for await` statement, and breaking to it exits the entire iteration when a terminal status arrives. A bare `break` inside the `switch` leaves the switch alone, and the loop proceeds to the next event.

```typescript
loop: for await (const event of stream) {
  switch (event.type) {
    case "session.status_idle":
      if (event.stop_reason.type !== "requires_action") break loop;
      break;
    case "session.status_terminated":
      break loop;
  }
}
```